# Measuring Quiet Customers Against Their Own Rhythm

Anthropic's Small Business plugin, published in the GitHub repository anthropics/knowledge-work-plugins, contains a skill called review-reputation. One of its reference files, `churn-signals.md`, covers quiet customers and win-backs. The file starts from the premise that most customers do not complain before they leave; they just stop. Finding them is therefore treated as a data job, not a sentiment job.

The central method is to set the rhythm per customer, not per business. A customer counts as quiet when the time since their last order has stretched well past their own normal interval. The skill rejects a single company-wide average as the yardstick, because comparing everyone to it produces a list full of annual customers who are perfectly happy.

For each customer with three or more orders or jobs, the file defines three quantities:

```
their normal interval = median gap between their own orders
quiet                 = current gap > 2× their normal interval
gone                  = current gap > 3× their normal interval
```

The baseline is a median of that one customer's gaps. A current gap of more than twice the baseline earns the label "quiet", and more than three times the baseline earns the label "gone".

The formula has a threshold. A customer with fewer than three orders has no personal rhythm to measure. For those customers the skill tells Claude to compare them to the business's median interval instead, and to label them as an estimate in the report, so the owner can see which readings rest on a customer's own history and which rest on the business-wide figure.